**Q: My understanding is that when I touch a Foundry service file in the Anthropic SDK for PHP, I usually need to mirror the change on the Bedrock side. Is that accurate?**

That is accurate. REVIEW.md in anthropics/anthropic-sdk-php reports as Important a change to a file in `src/Foundry/Services/` that its `Mantle` counterpart in `src/Bedrock/Services/` does not get. The rule also runs in reverse: a change to a `Mantle` file in `src/Bedrock/Services/` is flagged when its counterpart in `src/Foundry/Services/` is left without it.

There is one exception. A one-sided change is not reported when the platforms differ on that point.